**Which files to edit to tunnel Claude's OAuth calls**

To let Claude Enterprise reach an authorization server such as `https://sso.example.corp:8443` through an MCP tunnel, Docker Compose deployments need edits in two files. In `config/mcp-proxy.yaml`, add the route:

```yaml
routes:
  auth: https://sso.example.corp:8443
```

In `config/tunnel-client.yaml`, list the same name:

```yaml
servers:
  - name: auth
```

Deployments managed with Helm, Argo CD, or `kubectl apply` put the `auth` route entry in their chart values instead, under `gateway.config.routes`. In every case it joins the routes that already exist for MCP servers.